**Q: Our Managed Agents definitions only set `name`, `enabled`, and `permission_policy` per tool. Did the August 2026 `configs` change make those invalid?**

They stayed valid. With the August 19, 2026 update to Claude Managed Agents, requests passing only `name`, `enabled`, and `permission_policy` in the `agent_toolset_20260401` `configs` array continued to work.

Here is what that update defined. Each entry in `configs` was identified by its `name`, and a `type` field typed the entry, but `type` was optional. In the typed SDKs, `configs` entries became per-tool types, so that is the place to look if your code builds these entries through SDK types. The change arrived together with tool-specific fields such as `max_content_tokens` for `web_fetch` and `user_location` for `web_search`.